**`CLAUDE_AX_PREPARK_MS` in screen reader mode**

`CLAUDE_AX_PREPARK_MS=50` restores a pause that Claude Code's screen reader mode dropped in version 2.1.287 on October 1, 2026. Before that release, the mode paused with the cursor at the start of a line before writing a new or changed line. The update made it write those lines without the pause.

```
CLAUDE_AX_PREPARK_MS=50
```